Priya maintains an MCP server for a travel company and sees a long latency tail in her load tests. The percentiles tell her that some calls are slow, but she wants to match each slow call against her server's own logs and plot latency over time.

The MCP Inspector CLI can save every call. In a `--load` run, which calls a tool repeatedly and concurrently, `--output <path>` writes one NDJSON line (one JSON object per line) for each measured call:

```bash
mcp-inspector --cli <server> --method tools/call --tool-name search \
  --tool-arg query=mcp --load --load-duration 30 --output calls.ndjson
```

The file supports analysis that the summary can't do, such as her own histogram, a scatter over time or a join against server logs. The summary still goes to stdout. Lines appear in completion order, and calls made during a `--load-warmup` period are not written.